**Finding symbols without scanning files**

Locating symbols in a very large monorepo without a file scan is the purpose of adding a code intelligence plugin to Claude's setup. Two other measures go with it: generated and vendored code should be blocked from being read, and every area of the repo should have test and lint commands of its own. All three are recommendations for Claude Code in "The path to an AI-native SDLC," which Anthropic published on December 17, 2026.